A grant-writing assistant built on Claude Managed Agents (beta) gives the budget narrative to a helper agent. The nonprofit staff want to read that narrative as it forms, but the page stays blank until the helper is done, although the lead agent's own text appears live.

In a multiagent session every agent runs in its own thread, a separate event stream with its own history. Live previews, the partial text sent during generation, are scoped to a thread. The session-level stream previews only the primary thread, where the coordinator runs, and no parameter makes it carry a child's deltas. The app has to open the helper's thread stream:

```
GET /v1/sessions/{sid}/threads/{tid}/stream?event_deltas%5B%5D=agent.message
```

The helper's thread id arrives as `session_thread_id` on the `session.thread_created` event. Only plain assistant text is previewed there, so the helper's report to the coordinator still won't stream.